Priya maintains an MCP server for a team wiki. Tool calls come back quickly in every test she runs, yet editors complain that when fifty people watch the same page, some of them see a change noticeably late. Her request timings can't explain it, because a request's latency says nothing about what it costs the server to push an update to many listeners, or how long each one waits.

The MCP Inspector's load testing has a mode for this, called notification fan-out. Passing `--load-subscribe <uri>` opens several sessions, subscribes each one to that resource, and measures delivery of `notifications/resources/updated` in place of request latency. `--load-subscribers` sets how many sessions open, with a default of `1`. More than one subscriber needs an HTTP or SSE server.

```bash
mcp-inspector --cli https://example.com/mcp --method tools/call --load \
  --load-subscribe docs://1 --load-subscribers 50 --load-duration 30
```